Brand Voice's tips for searching Box cover sharing, recency and metadata. The Tribe AI plugin's discover-brand skill is told to check shared folders with company-wide access and to look for folders shared with the marketing or brand team. Searching for recently modified brand documents is its way of finding the latest version. Box metadata search lets it filter results by content type or by custom attributes.